After pointing a podcast show notes generator at `claude-opus-5-6`, its developer saw requests succeed and considered the job done. The settings for how hard the model works, how long a reply may run and what the instructions say all date from Claude Opus 5.

Three tuning steps remain for Messages API code, whatever the starting model: test several effort levels, revisit the output token limit, and review the prompts. Coming from Claude Opus 5, the default effort on Claude Opus 5.6 is lower, so set the level explicitly and compare results at several levels. Thinking can't be disabled on Claude Opus 5.6, so budget for thinking tokens as well. Where the prompt review changes `system`, apply the edit in new conversations; in a running one, you might need to drop the failing blocks.